Skills over MCP, Anthropic's feature that lets an MCP server deliver skills alongside its tools, isn't available to some organizations during the beta. These include organizations with HIPAA, zero data retention, or FERPA. A further limit applies to skills from connectors, which also aren't available to some other organizations, including those with customer-managed keys. Anthropic stated both limits on November 24, 2026.